**True or false: four claims about Claude user profiles**

A user profile registers one end customer so that Claude requests can be attributed to it. Decide on each claim before reading the answer.

**1. "The Python and TypeScript SDKs use the identical method name for creating a profile."**
False. Python calls `client.user_profiles.create`, and TypeScript calls `client.userProfiles.create`. The call hands back a profile object, and its `id` is the value to attach to that customer's requests.

**2. "A team sending traffic through Vertex AI may keep its profiles in an organization on Claude Platform on AWS."**
True. Such an organization is an accepted alternative to a Claude API organization for both Vertex AI and Amazon Bedrock traffic. The team still has to link its Google Cloud project (or, for Bedrock, its AWS account) to that organization before sending an ID.

**3. "The same alternative serves Microsoft Foundry."**
False. It is offered for Bedrock and Vertex AI. For Foundry, which lacks the `/v1/user_profiles` endpoints, the profiles are made in a Claude API organization, and the organization that holds the Foundry resource is linked to it ahead of any tagged request. One more condition applies: attribution works only for Foundry deployments hosted on Anthropic.

**4. "If a tagged request on Bedrock or Vertex AI comes back successfully, the ID belongs to a real profile."**
False. On those two platforms, success is no evidence that the ID matches a profile. Take the ID from the customer record where you stored it at registration. On Bedrock, also remember that only some models and endpoints take the ID, and that elsewhere it can return a 400.